**Claude Console invitation expiry**

A Claude Console invitation is time-limited. After an organization Admin invites someone to the Console organization, that person has three weeks to accept the invitation via email. The invitation expires if that period passes without acceptance. Newly invited users are shown on the Members page (platform.claude.com/settings/members) with a "Pending" badge.